**Why Canvas comes first when linking it to Claude for Education**

An administrator linking Canvas to Claude for Education starts in Canvas and finishes in Claude. A developer key is made first, and saving it generates a Client ID. That ID is then entered to install the app in Canvas. Last, the Canvas connector is enabled in Claude for Education organization settings, using a Client ID and Deployment ID looked up in Canvas. Key, app, connector: this is the sequence for setting up the Claude LTI integration.